# Comparison: Claude's frontends without and with Skills

Skills are documents of instructions and domain knowledge that Claude loads on demand. In "Improving frontend design through Skills" (November 12, 2025), Anthropic showed five before-and-after pairs that cover two separate limitations.

**Design taste.** Three pairs used the same prompt without and then with a frontend design skill.

| Interface | No skill | Frontend design skill |
|---|---|---|
| SaaS landing page | Inter font, purple gradient, standard layout | Distinctive typography, cohesive color scheme, layered backgrounds |
| Blog layout | Default system fonts, flat white background | Editorial typeface, atmospheric depth, refined spacing |
| Admin dashboard | Standard components, minimal visual hierarchy | Bold typography, cohesive dark theme, purposeful motion |

The "no skill" column overlaps with what the skill's `<frontend_aesthetics>` prompt tells Claude to avoid. That list covers overused font families (Inter, Roboto, Arial, system fonts), clichéd color schemes (particularly purple gradients on white backgrounds), predictable layouts and component patterns, and cookie-cutter design without context-specific character.

**Architecture.** The other two pairs concern artifacts, the interactive, editable content such as code or documents that Claude creates and displays alongside a chat. At the time of the article, Claude in claude.ai built a frontend as one HTML file with CSS and JS, because frontends must be single HTML files to render properly as artifacts. Anthropic said this default limited artifact quality, and it tested the web-artifacts-builder skill against it.

| App | No skill | web-artifacts-builder |
|---|---|---|
| Whiteboard | Very basic interface | Cleaner and more featureful, with drawing of different shapes and text |
| Task manager | Functional but very minimal | "Create New Task" form with Category and Due Date |